# Negative test plan for a `fallbacks` request builder

**Feature under test:** code that builds the `fallbacks` field for server-side fallback, the Claude API beta (`server-side-fallback-2026-07-01`) that retries a refused request on another model. Each case sends a deliberately bad value and expects a 400 `invalid_request_error`.

**Fixtures.** The requested model is one that supports the feature: `claude-opus-5-6`, `claude-opus-5-5`, `claude-opus-5`, `claude-sonnet-5-6`, `claude-sonnet-5-5`, `claude-fable-5-2`, `claude-fable-5-1`, `claude-fable-5`, `claude-mythos-5-2` or `claude-mythos-5-1`. Valid targets come from `allowed_fallback_models` on `GET /v1/models/{model}`.

1. **Four entries.** Expect `fallbacks: List should have at most 3 items after validation, not {count}`. Three is the maximum.
2. **The requested model as its own fallback.** Expect `'{entry}' is not a valid fallback target for '{model}'.` A model outside the permitted list, or one the caller can't access, fails with the same message.
3. **Two entries that resolve to one model.** The check compares resolved models. Expect:

   ```text
   `fallbacks[{index}].model` '{entry}' duplicates an earlier entry in the fallback chain.
   ```

   Dropping either entry repairs the list.
4. **A bare model name as the value**, such as `"fallbacks": "claude-opus-5"`. Expect `fallbacks: Input should be a valid array`, because `"default"` is the only string the field takes.
5. **An entry whose `thinking.type` is `between_tools`.** Expect a message saying it `cannot be set on a fallback entry`. That type goes on the request's top-level `thinking`, or the entry gets another type.
6. **A list on Claude Haiku 5.5.** That model has no fallback models. Expect ``'{model}' does not support the `fallbacks` parameter.`` The builder should omit `fallbacks` and leave the retry to the client.